**The `messages` array in Inference hooks frames**

`messages` carries conversation content in the frames (JSON request bodies) that Inference hooks send to a Claude Enterprise organization's AI security server. Every entry has a `role` of `user` or `assistant` and a `content` array of blocks. The block's `type` tells them apart: `text`, `tool_use`, `tool_result`, or `attachment`. A `text` block holds its content in a `text` field. Tool results appear under the `user` role, matching the public Messages API content model.

```json
{
  "role": "user",
  "content": [
    { "type": "text", "text": "Summarize the attached report." }
  ]
}
```